**Runbook says "certificates auto-rotate." Does that cover the tunnel CA?**

*The ops runbook I was handed claims that everything certificate-related on our Claude Enterprise MCP tunnel rotates by itself. Can I trust that line?*

Not for the certificate authority (CA). The tunnel stack doesn't renew the CA of a Claude Enterprise MCP tunnel, and requests through the tunnel fail once that CA expires. Replacing it is a job that your team has to schedule and finish ahead of time, so correct the runbook and give the task an assignee.

One case changes your starting point. If you're looking at the CA because a credential leaked, check the guidance on when to respond to a leak first, and begin the replacement after that.